Sora 2 Image-to-Video (`sora2-i2v`) in QuickDesign is billed by duration lookup, meaning each allowed clip length has its own fixed price instead of a per-second rate. The QuickDesign skill in anthropics/claude-plugins-community gives the prices as `4s=40cr`, `8s=65cr` and `12s=95cr`, that is, 40, 65 and 95 credits. The skill calls this pricing "Linear-ish" and notes that it works out cheaper per second than Seedance 2.0 R2V at 1080p.